Money and volume come from different endpoints when an organization looks back at its Claude activity. A report that needs amounts in USD calls `GET /v1/organizations/analytics/cost`. A report that needs the number of tokens or the number of requests calls `GET /v1/organizations/analytics/usage`. The data is historical in both cases, and the caller chooses the dimensions to split it by. Together the two endpoints form the Usage and Cost Analytics API, a beta on Claude Platform.